**I get invoices as email attachments all day. If I hook Gmail up to Claude, can it open them and read what's inside?**

No. Claude's Gmail connector can see email metadata, and that includes metadata about attachments, but it cannot access the content of an attachment.

The connector does cover the messages themselves. You can search and read emails by asking in natural language, and Claude can draft emails with proper formatting and context. It can send, reply to, and forward messages, organize mail with labels and threads, and list the drafts saved in your Gmail account. By default, outside Auto mode, Claude asks for your approval before each send, reply, or forward.